**Q: I figured the SDK thread helper persists chats for me, so I was about to delete our conversation table. Safe?**

Don't delete it if conversations need to survive a restart. The SDK helper for message threads (a beta feature of the Claude Messages API) keeps the conversation in memory and nowhere else, so its copy ends with the process.

The server won't serve as a backup either. A thread expires 5 minutes after its last request, the API deletes it no more than 1 hour after its last use, and no API exists to list or read one. Any application whose conversations must outlive the process has to store its own copy, which it can later send in full in a new create request.